**A `Stop` prompt hook with several conditions**

A Claude Code `Stop` hook of type `"prompt"` can test several conditions in one prompt. This one checks three and tells the model which JSON to return. On `"ok": false`, Claude receives the reason and continues working. `SubagentStop` hooks use the same format to evaluate whether a subagent should stop.

```json
{
  "hooks": {
    "Stop": [
      {
        "hooks": [
          {
            "type": "prompt",
            "prompt": "You are evaluating whether Claude should stop working. Context: $ARGUMENTS\n\nAnalyze the conversation and determine if:\n1. All user-requested tasks are complete\n2. Any errors need to be addressed\n3. Follow-up work is needed\n\nRespond with JSON: {\"ok\": true} to allow stopping, or {\"ok\": false, \"reason\": \"your explanation\"} to continue working.",
            "timeout": 30
          }
        ]
      }
    ]
  }
}
```